At 150,000 input tokens, a Claude Messages API request that has opted in to threshold compaction (the beta feature that auto-summarizes older context) starts compacting, unless a different threshold was chosen. The lowest allowed threshold is 50,000 tokens. The field that controls this point is `trigger`, inside the `compact_20260112` edit in `context_management.edits`. Here is that edit as a Python dictionary, set to the minimum:

```python
{
    "type": "compact_20260112",
    "trigger": {"type": "input_tokens", "value": 50000},
}
```